`async_tools` is spelled `asyncTools` in Java and PHP and `AsyncTools` in C# and Go. In Claude Managed Agents (beta), giving it the following value at session creation turns on async tools:

```json
{"type": "enabled"}
```

The agent can then keep working and respond to messages while its tool calls run. One caution applies: async tools change how the client answers tool calls, so a developer should learn that behavior before turning them on.